A travel-planning agent built on the Claude API searches flights, checks hotels and drafts an itinerary over many steps. Its eval logs one duration and one cost per episode, meaning one complete run of a task. Some episodes take far too long, and the team is arguing about whether to change models or blame the flight search service.

Episode totals can't settle that argument, because at that granularity a slow tool is indistinguishable from a slow model. An agentic eval needs a per-call breakdown: record tokens, cost and timing for each model call and for each tool call, in addition to the episode total. Token counts for the model calls come from the `usage` block of each API response. With those rows in hand, the team can see whether the seconds went to Claude's requests or to the flight search.